**Q: A span for one of my long Claude conversations has no system prompt and starts midway through the chat. Is the OpenTelemetry export broken?**

Most likely the content went over the span's size limit, which is 0.75 MB by default in the Full content mode that exports prompts and responses. Check `anthropic.content.truncated`: the Anthropic SDK or the Claude API sets it to `true` when it shortens a span's content. What gets cut depends on the kind of span. Request spans lose the system prompt and the earliest messages first, which matches what you're seeing. Tool spans are trimmed from the other side, dropping blocks from the end of the tool result. Images and documents show up only as their type.